**Q: I'm already on the Anthropic SDK's tool runner. If I want to compact the conversation, do I need to work out the timing and send that request myself?**

No, the tool runner has a helper for it. The tool runner is the SDK helper that drives the tool-use loop: when Claude calls one of your tools, it runs the tool and sends the result back.

Its compaction helper is a method on the runner that sends the compaction request on your behalf. It does so once the current turn and that turn's tool calls have finished. The request is for on-demand compaction, the Messages API feature in which Claude writes a summary that replaces the conversation's earlier messages when your application asks for one.